**Reviewing last month's Anthropic activity without a logging setup**

Question: We never configured any logging for our S3 customer-owned storage bucket. What can I still learn about Anthropic's access last month?

Answer: You can see the role assumptions. For Amazon S3 buckets used with Enterprise Frontier Safeguards (beta), AWS CloudTrail records each time Anthropic assumes one of your IAM roles. Open **Event history** in `us-east-2`. It shows one region at a time and keeps those records for 90 days with no setup. Each record carries a source identity naming the kind of work, and every later call in that session carries it too. **Event history** doesn't show object reads, writes and deletes, which are S3 data events. To record those, turn on data event logging for the bucket, which AWS charges for.